A freelance developer named Tomás is adding a feature to a client's travel-planning assistant: a way to condense a long chat whenever the app chooses. Before he quotes the job, he wants to know whether the Claude API feature for this is finished, whether it works everywhere, and what his requests must carry to use it.

The feature is on-demand compaction, which returns a summary of the messages an application sends, at a time the application picks. As of Anthropic's September 14, 2026 announcement, it is in beta, and it is offered on select models on the Claude API rather than on all of them. It is used with the `compact-2026-09-04` header. Tomás therefore checks that his client's model is among the supported ones, includes `compact-2026-09-04` as the header, and tells the client that the feature has beta status.